A model that runs the prefix check, meaning one that tests sent-back thinking against the conversation that produced it, is required for every step of a kept-thinking test after Claude API compaction (beta). The reason is that a Claude model unable to read a thinking block discards it and returns no error, so the absence of an error would prove nothing. Claude Fable 5.1, with the ID `claude-fable-5-1`, is the first model that performs this check.